**Customer use**, as the Verification Portal defines it for the Enterprise Frontier Safeguards beta on Claude Platform, covers any organization whose product or service is used by people outside the business. It still applies if the product is free or end users cannot prompt the model. **Internal use** is narrower: only the company's team uses Claude, such as for coding help. The answer can take effect immediately. A switch to **Customer use** ends access that is only for internal use, can block some requests, and can't be reversed without support.